**Q: I'm reading through a teammate's logs and keep seeing IDs that start with `msgbatch_`. Is that a single message from Claude, or something else?**

That prefix marks a whole batch from the Message Batches API, which processes many Messages requests asynchronously. In the output of the Claude Cookbook's tutorial from October 8, 2024, which uses the Python SDK's `client.beta.messages.batches` methods, the batch object had `type='message_batch'` and an ID beginning with `msgbatch_`, such as `msgbatch_011FAkvqkL8pEskdyS3xdmNW`. That one ID covered four requests. You pass it to `client.beta.messages.batches.retrieve(batch_id)` to check the batch's status, and to `client.beta.messages.batches.results(batch_id)` to read the responses once the batch has ended.